**I got `organization_on_hold` while pulling Message Batch results from the Claude API. Is that an expected code? What status goes with it?**

It is one of the listed error codes for Retrieve Message Batch results, the endpoint at `GET /v1/messages/batches/{message_batch_id}/results` that streams a batch's results as a `.jsonl` file. `organization_on_hold` is returned with HTTP status 400, and you find it in the response body as the value of `error.details.error_code`.

Two other codes listed for this endpoint, `cmek_key_disabled` and `claude_code_key_creator_not_member`, use status 400 too. If your code needs to single out `organization_on_hold`, compare the `error.details.error_code` value, since the HTTP status is the same for all three.